The monthly revenue figure on Hana's dashboard is higher than what Stripe shows, and the board of her subscription meal service meets soon. The SQL behind the dashboard runs without errors, so she has no message to search for, only a total she doesn't trust.

The Supersql plugin in the Claude marketplace has a skill for this, supersql-check-numbers. Its listing says it deals with wrong numbers in SQL: totals too high, rows missing, two reports that disagree, or a dashboard that does not match Stripe or the spreadsheet. The skill covers how to find the cause in a few queries. One cause it names is joins that repeat rows, where combining tables makes the same row appear more than once. Hana can bring the dashboard query to Claude with the plugin added. Running against her own database also requires the Supersql app on her Mac.